**I'm new to the Model Context Protocol and keep reading that a "handshake" was removed. What did it actually do?**

When SEP-2575 ("Make MCP Stateless", created 2025-06-18) was written, MCP required a mandatory 3-way initialization handshake. A client and server had to complete it before they could exchange any resources. The handshake negotiated and established three things:

1. The MCP protocol version.
2. The server's capabilities and `serverInfo`.
3. The client's capabilities and `clientInfo`.

SEP-2575 proposed removing that handshake and offering separate, stateless ways to exchange the same information. The proposal has reached Final status and is kept as a historical record of the design as accepted, so the current MCP specification is the authority on what implementations must do today.